**I'm drawing a data-flow diagram for our tracing setup. Which arrows do I draw for spans that the Claude SDK creates, and where do they end up stored?**

Draw one arrow from your own environment to your exporter. OpenTelemetry spans from Claude SDK tracing, the client-side spans, go directly along that path. Spans from API tracing need a separate arrow, because Anthropic sends those to the OTLP/HTTP endpoint that you configure as a destination.

For storage, label the receiving box with the service that you chose. After delivery, that service holds the data outside Anthropic, and its own retention and access controls apply. Questions about how long SDK spans are kept or who can read them are answered by that service's settings.